**Sonnet 5.5 and Haiku 5.5 are both 5.5 models. They understand each other's thinking, right?**

Only in one direction. Claude Sonnet 5.5 reads the `thinking` blocks that Claude Haiku 5.5 produces, on every platform that offers both models, so escalating from Haiku 5.5 to Sonnet 5.5 keeps the reasoning. Claude Haiku 5.5 does not read Claude Sonnet 5.5's blocks.

Route a turn from Claude Sonnet 5.5 to Claude Haiku 5.5 and the request still returns 200, but the Sonnet 5.5 blocks are left out of that call. With the preserved-thinking beta header on, each is reported like this:

```
{"type": "thinking_dropped", "reason": "model_binding_mismatch", "path": ...}
```

The blocks remain in your `messages` array; only that request goes without them.